**Q: I'm debugging a Zoom RTMS app and want more detail from the SDK's logs, ideally as JSON. Is there a setting for that?**

Logging in the Zoom RTMS SDK is controlled by three environment variables, listed in the RTMS SDK quickstart of the partner-built Zoom plugin. `ZM_RTMS_LOG_LEVEL` sets the level and accepts `error`, `warn`, `info`, `debug` or `trace`. `ZM_RTMS_LOG_FORMAT` accepts `progressive` or `json`. `ZM_RTMS_LOG_ENABLED` controls whether logging is enabled. The quickstart shows them as `info`, `progressive` and `true`. For your case, change the first two:

```bash
ZM_RTMS_LOG_LEVEL=debug
ZM_RTMS_LOG_FORMAT=json
ZM_RTMS_LOG_ENABLED=true
```

`trace` is also available if `debug` is not the level you want.